A Claude Home Screen widget, the kind of custom phone widget Anthropic released in beta on December 14, 2026, can use one app that the user has connected to Claude, or websites that the user approves. Some widgets need access to the user's apps or other information, and for that reason Claude usually asks for permission first.